**`@Claude what do you remember about this channel?`**

In Claude Tag, the Slack message `@Claude what do you remember about this channel?` asks Claude for the contents of channel memory, where entries saved for everyone in that channel are kept. It is the first step when a saved policy changes. For example, if a marketing team once saved a $5,000 cap on conference sponsorships and the cap has since moved, ask this question to see the entry, then tell Claude to update it.